Diego freelances on architectural walkthroughs made in Unreal Engine. A client has asked for a Zoom meeting inside one of them, and he has a download ready and an empty class file open. He wants to know what should come first.

According to the Meeting SDK Unreal Guide in the partner-built Zoom plugin for Claude, the first step is a version check. Item one of its practical guidance reads: "Validate wrapper version alignment before coding." The wrapper is the Unreal Engine integration of the Zoom Meeting SDK, exposed through C++ and Blueprint.

The guide offers one reference point for the check. The local package it was validated against was `zoom-meeting-sdk-unreal-engine-6.1.5-full`, listed with `UE v5.4.3`. Diego notes his wrapper version and his engine version, confirms that they align, and only afterwards begins writing the integration.